**I assumed L'Oréal had never worked with AI before generative models came along. Is that right?**

That assumption is mistaken. According to the Claude Platform case study on L'Oréal, the company spent years developing and deploying traditional AI applications before it started with generative AI in 2023. At that point it needed to democratize AI capabilities across its global workforce while keeping security, governance and business value intact. One key challenge concerned data: L'Oréal wanted employees to be able to access and analyze it without having technical expertise, and without someone developing a custom dashboard for every inquiry.